If you want code formatted automatically each time Claude Code edits a file, or want lint to run before a commit is made, what you need is a shell command attached to a Claude Code action. The command can be set to fire either ahead of the action or once it has happened. Claude Code provides this through a feature named hooks.